Anthropic proposed a change to a publisher's billing details while the finance controller was on leave. Back at her desk, she wants to know whether a colleague agreed to it or turned it down.

In the Claude API, the compliance activity feed (`GET /v1/compliance/activities`) records a `billing_detail_updated` activity when one of the organization's billing details is changed. Its `action` field says what the member did. The values `proposal_accepted` and `proposal_declined` answer the controller's question, since they cover a change Anthropic proposed. `set` means a value was set, `removed` means one was removed, and `unspecified` is the fifth possible value.

```
GET /v1/compliance/activities?activity_types[]=billing_detail_updated
```

The activity does not include the value itself. She will see that a proposal was accepted or declined and which `actor` did it, but not what the detail was changed to.